**We deploy Claude on Vertex. Will `inline-tools-2026-09-15` let us change tools between turns?**

*I picked it because it has the later date.*

Not on Vertex. Mid-conversation tool changes (beta), which add and remove Claude's tools between turns without losing the cached prefix, require one of two beta headers:

| Header | How tools are specified |
|---|---|
| `inline-tools-2026-09-15` | By value (full definition) or by reference |
| `mid-conversation-tool-changes-2026-07-01` | By reference only |

Bedrock Mantle and Vertex offer only `mid-conversation-tool-changes-2026-07-01`. You therefore name tools with a `tool_reference`, and any tool you add must already be declared in `tools[]`. Earlier previews used a different header and different block shapes, both deprecated. The model must also support the feature; Claude Sonnet 5 does not.